A refusal ends a Claude API request unless the developer has asked for a fallback, because refusal fallbacks are strictly opt-in. For that reason, anyone writing a new integration against Claude Fable 5.2, model ID `claude-fable-5-2`, should make opting in the default. Doing so takes the beta messages call rather than the regular one, plus the beta header `server-side-fallback-2026-07-01`. The request field that switches the server-side behavior on is named `fallbacks`.